**Case Study: Clearing an Engineering Backlog with Agents at Anthropic**

The fourth lesson of Anthropic's June 24, 2026 article "Building effective human-agent teams" is to build trust over time. Teams at Anthropic grant agents autonomy in proportion to demonstrated reliability and then expand it deliberately. The article reports that engineers have successfully dispatched agents to handle 500 bug fixes independently, and adds that things did not start off that way. One engineering leader's experience shows the progression.

**The setup.** The leader took on a new team with a big backlog and invited a few humans and a few agents to sort and prioritize it. One set of agents read every item, figured out whether anyone was working on it, and assigned a complexity score to anything unowned. A second set read from that list, filtered to the medium and low complexity items, and created code changes.

**Early oversight.** Humans initially reviewed every decision an agent made and marked those that required human input. They then taught the agents to surface such decisions directly, so that decisions with hard tradeoffs always had a human in the loop.

**The weekly routine.** Each week the leader and his team asked the agents for a report that included "lessons & missteps," so that the agents would keep track of mistakes and avoid making them again. Over time he handed them more and more complex code changes and spent less time guiding their day-to-day tasks.

**After independence.** Once the agents were more independent, he coached them to treat human attention as scarce. They were to batch questions for a single pass of answers, repeat key context so a human could get up to speed quickly, and limit how many things each human saw at once.